**Q: I've talked with Claude about my job plenty of times. Won't ip-legal setup just fill in my profile from those chats?**

No. The cold-start-interview skill of the claude-for-legal ip-legal plugin builds a fresh professional profile from two inputs only: the answers you type and the documents you explicitly share. It tells Claude not to read your personal Claude history, unrelated conversations or your home-directory CLAUDE.md, and not to fill gaps from ambient context, prior sessions or user memory. Something relevant may surface in the current conversation, such as an earlier mention of your company. In that case Claude is to ask before using it. Nothing personal is to go into the practice profile unless you type it or approve it.